An agent's system prompt, the schemas of its custom tools, the content of memory, and any skill file whose text is written in the configuration through the `content` argument are all saved by Terraform. If you define Managed Agents resources with the beta Anthropic Terraform provider, expect to find each of these in Terraform state, the plain-text record of what you configured.